**Can I hand the Claude Agent SDK my own conversation ID, say the one my web app already uses?**

Not directly. As the Claude Cookbook recipe "Hosting your agent" (published May 22, 2026) explains, the SDK generates its session IDs itself and you cannot pick them. The recipe's Python server, `hosting/server.py`, solves this with a small map from the `session_id` that the caller supplies to the SDK's internal session ID.

Your web app can therefore keep addressing a conversation by its own identifier through `POST /sessions/{session_id}/messages`, provided the value passes the server's format validation. The server translates it into the ID the SDK knows. The map is saved under `/data`, beside the session transcripts.